Anthropic's eligibility list is what a platform checks an end customer against before onboarding them to Enterprise Frontier Safeguards (EFS), in beta on Claude Models on Google Cloud (Google managed). An end customer is a customer to whom the platform serves Claude. Download the list, match the end customer against it, and keep the list's ID, which starts with `elst_`. That ID is passed later when creating the end customer's user profile. If the end customer isn't on the list, ask your Anthropic account team.